**Why isn't Claude Code picking up the output style I just edited?**

*I tweaked my custom style's Markdown file while my terminal session was open. I thought edits reload live, but nothing changed.*

They don't reload in the terminal. Claude Code reads output style files when it starts, so a style you create or edit during a running session needs a restart before the change is picked up. To switch to a custom style, run `/output-style <style>` in the terminal, or run `/config` and choose it under **Output style**. Selecting a style is different from editing its file: the switch applies starting with your next message (before v2.1.251, only after `/clear` or a new session).